**The "Concise" output style in Claude Code**

"Concise" is a built-in output style that arrived in version 2.1.237 of Claude Code, Anthropic's agentic coding tool. With this style selected, Claude leads with results and skips preamble and narration. The changelog says the work itself is still done just as thoroughly. To turn it on, open `/config` and pick it under Output style.